A connection to api.pagespool.com is one of two things that come with a Claude marketplace plugin for solving 3x3 puzzle cubes. It is provided by the connector Pagespool for Dikcube. Alongside that connector sits a skill, cube-solver, intended for people whose cube is mixed up and who want it solved. These two items make up the "What's included" list of the plugin called Cube Solver.